A choir director has worked out a four-chord progression note by note and wants her singers to hear it played on an instrument before rehearsal. She does not want a system to compose something new from a description. She wants her own notes turned into sound.

Music Generator, a plugin listed in the Claude marketplace, fits this case. It is described as a chord arranger: it turns explicit MIDI notes, meaning notes written out in the MIDI format, into an instrumental audio file played with the instrument the user chooses. The file is saved in the user's MegaScenes library.

The plugin arranges only the notes that are supplied to it and does not use a text-to-music model. The director therefore provides her notes as MIDI, names the instrument, and finds the resulting audio in her MegaScenes library.